Hoping to help search tell questions from answers, a developer on a meeting-calendar assistant types "QUESTION:" in front of each user request before turning it into a vector. The embeddings provider is Voyage AI by MongoDB, as Anthropic has no embedding model.

Voyage AI's `input_type` parameter already does this kind of labelling. When it is set, a fixed prompt is placed before the text prior to embedding:

- `input_type="query"` adds `"Represent the query for retrieving supporting documents: "`.
- `input_type="document"` adds `"Represent the document for retrieval: "`.

A request such as "When is Apple's conference call scheduled?" is thus embedded as "Represent the query for retrieving supporting documents: When is Apple's conference call scheduled?". The developer sends user requests with `input_type="query"` and calendar entries with `input_type="document"`. In retrieval work the parameter should never be omitted or set to `None`.